**Why capital letters don't make an instruction binding**

Fatima, a game developer, has written "NEVER rename asset files" in bold capitals in her project's `CLAUDE.md`, an instruction file that Claude reads. She assumes the strong wording settles the matter.

In Claude Code, that line is a non-deterministic instruction: the user writes it and Claude, the model, reads it. A prompt, `CLAUDE.md` and a skill all belong to this kind. The model decides what to do with the information. It usually follows such instructions, but there is no guarantee, however strongly they are worded.

Fatima can keep using `CLAUDE.md` and prompts for guidance that allows exceptions. If renaming an asset must never happen, she needs the other kind of instruction, one she configures and Claude Code applies, such as a hook or a deny rule.